**Q: We sell in a lot of countries and care about how our brand sounds. How fast does Intercom's Fin reply, and can it handle other languages and our style?**

Anthropic's case study on Intercom covers all three points for Fin, Intercom's Claude-powered AI support agent. On speed, it reports that Fin reduced response times from 30 minutes to seconds. For international customers, Fin delivers responses in over 45 languages. On style, each business gets a customized tone of voice and a customized answer length. Fergal Reid, VP of AI at Intercom, described the speed change this way: "Previously, someone might spend 30 minutes searching through help articles. With Fin powered by Claude, they get their answer instantly."